**Q: I went through the setup for Claude Code desktop notifications and I'm on a supported terminal, yet nothing shows up. What else can block them?**

Two things are left to check. The first is the operating system: open your OS settings and confirm that the terminal application itself, such as Ghostty, Kitty, or iTerm2, has permission to show notifications. The second is tmux. When Claude Code runs inside tmux, desktop notifications don't reach the outer terminal by default, so you need to enable passthrough in `~/.tmux.conf`:

```bash
set -g allow-passthrough on
```

Apply the line with `tmux source-file ~/.tmux.conf` and restart Claude Code. tmux older than 3.3 has no `allow-passthrough` option; there, set `preferredNotifChannel` to `"iterm2"`, `"kitty"`, or `"ghostty"`.